**An artifact's `new_mode` is `org`. Can I use `new_user_count` to report how many people can view it?**

No. On a `claude_artifact_sharing_updated` activity from the Compliance API (`GET /v1/compliance/activities`), `new_user_count` is the number of accounts on the explicit read allowlist after the change, and it is meaningful only when `new_mode`, the read sharing mode, is `users`. The same rule pairs each of the other counts with its own mode:

- `previous_user_count` (read allowlist, before) needs `previous_mode` to be `users`.
- `new_write_user_count` (write allowlist, after) needs `new_write_mode` to be `users`.
- `previous_write_user_count` (write allowlist, before) needs `previous_write_mode` to be `users`.

Under any other mode, disregard the count.